Before approving a colleague's upgrade pull request, Wen, a tech lead at a travel startup, wants to know what the automated tool changed in their Model Context Protocol (MCP) server and what remains to confirm.

According to the mcp-builder skill's Node/TypeScript SDK v2 guide in anthropics/skills, the MCP TypeScript SDK v1-to-v2 codemod (`@modelcontextprotocol/codemod`) rewrites four things: imports, `package.json`, registration calls, and handler context access. Wen can expect the diff to touch those areas.

The guide leaves follow-up steps to the developer. First, check that `zod`, the schema library used for tool inputs, ends up at `^4.2.0` or later; v1 used `zod ^3`. Then run the project's formatter and its tests. For more detail, the full migration guide is at `https://ts.sdk.modelcontextprotocol.io/v2/migration/upgrade-to-v2.md`.